**Briefing: "Running every layer of two businesses with Claude Code"**

"Running every layer of two businesses with Claude Code" is a session at Code w/ Claude 2026. It has its own page on claude.com, at https://claude.com/code-with-claude/session/ldn-ext-running-every-layer-of-two-businesses-with-claude-code, and that page gives a short description of what the session covers.

**Subject.** The session is about using Claude Code across every function of two businesses. The "layers" in the title correspond to these functions, and the description names seven of them:

1. Scoping
2. Proposals
3. Agentic products
4. Security scans
5. Newsletters
6. Market research
7. Pushing code to production

The list mixes engineering work with commercial and communication work. Security scans and pushing code to production appear alongside proposals, newsletters and market research, and all of them are presented as uses of the same tool, Claude Code.

**Approach.** The claude.com description states what the session is and what it is not, in these words: "Not a deep dive on one feature; practical look at Claude as operating system." The phrase "operating system" is the description's framing for Claude's role across the two businesses, and it matches the session's subject of every function rather than a single capability.